A book-club app asks Claude to copy out full quotations after every claim about a novel. The quotations are long, they inflate the output token count, and they are sent again as history on each follow-up turn.

The Claude API's citations feature fits this case. Put the novel's text in a `document` block with `citations.enabled` set to true, and drop the instruction to quote. Internally the model writes each citation in a standardized format, and the API parses that into the cited passage plus indices that locate it in the document.

The passage arrives in a field named `cited_text`, supplied as a convenience. It is excluded from output tokens, and it is also excluded from input tokens when the app passes it back in later turns. An app that used to request direct quotes might therefore see savings, although enabling citations adds slightly to input tokens.